Accountability rests with the person at the keyboard when an employee works on a laptop through a chat interface or through a personal agent harness such as Claude Cowork. The outcome is treated like any other activity carried out with that employee's credentials. Jason Clinton, Deputy CISO at Anthropic, assigns this arrangement to the human-credential end of the agentic identity spectrum he describes in his CISO guide.